**The connect token and the setup token of an MCP tunnel, side by side**

A Claude Enterprise MCP tunnel uses two kinds of token. The connect token authenticates the tunnel client's outbound connection. The setup token is meant to be revoked after setup, and an attacker holding both tokens can add their own certificate authority (CA) to the tunnel.

| Question | Connect token | Setup token |
| --- | --- | --- |
| Who secures it? | The organization, with its secrets-management controls | The organization, with the same controls |
| What upkeep applies? | Replace it in time | Revoke it after setup |
| Compliance API activity on creation | `tunnel_token_minted` | `tunnel_token_minted` |
| Compliance API activity on revocation | `tunnel_token_revoked` | `tunnel_token_revoked` |
| Which key encrypts its name? | Anthropic's key | Anthropic's key |

The activity rows are identical because the Compliance API records both kinds under one pair of names. Those two belong in an alert set of five, together with `tunnel_certificate_added`, `tunnel_certificate_revoked` and `tunnel_archived`. Alerts are not enough alone, so the tunnel's CAs also need checking after setup and on a schedule.

The last row holds even with customer-managed encryption keys. In that arrangement the organization's key covers the tunnel names and CA certificates added while the key is active. Token names stay under Anthropic's key, along with certificate fingerprints and connector URLs.

When an organization suspects a compromise, one of its duties is to notify its Anthropic account team.